`requires_action` normally tells a Claude Managed Agents client that a tool call is waiting for an answer, but self-hosted sandboxes have an exception. If the session emits `session.status_idle` with that stop reason and there is no pending `agent.tool_use` or `agent.mcp_tool_use` evaluated as `ask`, and no `agent.custom_tool_use` to answer, the worker failed the work item that it had claimed. The typical cause is a memory-store mount error, and that error is logged only on the worker host.